To see what a background task produced, Claude in Claude Code opens the task's output file with the `Read` tool. This replaced the `TaskOutput` tool, which was removed in v2.1.277. That tool kept only up to a maximum number of characters of the output, and the environment variable `TASK_MAX_OUTPUT_LENGTH` set the maximum. The variable was removed in the same version, so setting it on v2.1.277 or later has no effect.